Picking a specific block for a prompt cache breakpoint is optional in the Claude API's beta Rust SDK. When the goal is to cache as far as the last cacheable block, the cache control can sit on the request parameters themselves and not on any one block. That call is `params.cache_control(CacheControl::ephemeral())`, with `CacheControl` imported from `anthropic::types::messages`.

```rust
use anthropic::types::messages::{CacheControl, MessageCreateParams, MessageParam};

let params = MessageCreateParams::new(
    "claude-opus-5-6",
    [MessageParam::user("Summarize our discussion so far.")],
    16000,
)
.cache_control(CacheControl::ephemeral());
```